**New to preserved thinking on the Claude API. What should I look at first after a prefix-check test run?**

Read the count of replayed thinking blocks, and only then the count of drops. The prefix check runs when an earlier `thinking` block is sent back to the API, and it asks whether the conversation before that block is unchanged. A test slice that replays nothing gives the check no work, so a drop count of zero means nothing. That happens in three ways: the first request of any conversation has no earlier thinking to replay, short turns may come back without a thinking block, and a harness that strips thinking leaves nothing to check. Keep this reading order on every run.